**Model string for the successor to Claude Opus 5.5**

*What's the ID, what's it good at, and will my current settings be rejected?*

The ID is `claude-opus-5-6`. Anthropic built Claude Opus 5.6 for agentic coding that runs a long time and for knowledge work. Whatever you set today for thinking, effort, and tool choice on Claude Opus 5.5 is accepted on Claude Opus 5.6 as well, so those three parts of the request can stay in their current form.

If you reach Claude through a cloud platform, don't paste the ID in right away. Look up that platform's own model ID and setup steps first. Other parts of a request, such as schemas and MCP server names, do have breaking changes.